**Continuing a conversation after the last response failed (TypeScript Agent SDK)**

An exception at the end of a streaming-input session doesn't have to end the conversation in the TypeScript Claude Agent SDK. The exception comes from the loop that reads Claude's messages: it delivers the error result of the final response and throws right after. An application that wraps the loop in `try`/`catch` can handle the failure and carry on from there. The way forward is to call `query()` again, resuming the session that the earlier call ran.